A data engineer at a media company reaches Claude through Google Cloud (Anthropic managed). He is signed in with the `gcloud` command-line tool and wants to remove a transcript he uploaded earlier, but the snippet a teammate sent him points at `api.anthropic.com`.

The Delete File request on Google Cloud (Anthropic managed) goes to `claude.googleapis.com`. The project and the workspace are both written into the URL path, and the bearer token is an access token that gcloud prints:

```bash
curl https://claude.googleapis.com/v1/projects/$ANTHROPIC_GOOGLE_CLOUD_PROJECT/locations/global/workspaces/$ANTHROPIC_GOOGLE_CLOUD_WORKSPACE_ID/invoke/v1/files/$FILE_ID \
    -X DELETE \
    -H 'anthropic-version: 2026-10-21' \
    -H "Authorization: Bearer $(gcloud auth application-default print-access-token)"
```

He sets `ANTHROPIC_GOOGLE_CLOUD_PROJECT`, `ANTHROPIC_GOOGLE_CLOUD_WORKSPACE_ID` and `FILE_ID` first. The path runs through `locations/global`, then the workspace, then `invoke`, before the closing `/v1/files/$FILE_ID`.